Who should a developer contact when the Claude Tag API, the beta for Claude Enterprise organizations only, refuses to change a Bundle and the work has to move to claude.ai? Limited changes to some Bundles are open to channel managers and on-call members. Creating, editing, or deleting a Bundle calls for a Claude Tag admin or an organization owner. For deleting a Bundle that a channel rule applies, only the organization owner role has the permission.